# Vuetify MCP: an overview

Vuetify MCP is the official hosted Model Context Protocol (MCP) server for the Vuetify ecosystem. Its entry on the Claude marketplace carries the one-line description "Official Vuetify docs, APIs, and bins for AI agents." An MCP client, such as an AI agent, connects to the server and calls its tools to retrieve information.

## Clients and content

Claude, Cursor and Grok can all use the server, and so can other MCP clients. What they receive is live, queryable access to six kinds of material:

1. Component and directive APIs for Vuetify 3/4
2. Installation guides and feature guides
3. FAQs
4. Release notes
5. Guidance for the v3→v4 upgrade
6. The composable and component surface of Vuetify0, the headless part of the ecosystem, also written v0

## Where it runs

Because the server is hosted, clients reach it at a URL, and the transport is streamable HTTP:

```
https://mcp.vuetifyjs.com/mcp
```

## When the listing says to use it

The marketplace listing recommends Vuetify MCP for moments when an agent needs current Vuetify APIs "instead of training-cutoff guesses," meaning answers reconstructed from whatever a model learned before its training data ended. It offers four illustrations. An agent can install a Vite/Nuxt app the documented way. It can look up the props of VBtn. It can migrate a v3 project. It can also pull a v0 selection or form primitive before inventing one of its own.